# Code review: setting the payer on a Linked billing request

**Context.** Linked billing (beta, Claude API) lets a customer who has linked their Claude organization to our OAuth app pay for their usage of our product. The change under review sends HTTP requests as our operator service account, the non-human account that can bill linked customers. It adds this header, which names the user profile (our record for the customer), and nothing in the body:

```http
anthropic-user-profile-id: <the customer's user profile>
```

**Comment 1: we still pay for this request.** The `anthropic-user-profile-id` header belongs on every request the operator service account sends for a linked customer, so keep it. It identifies the customer, but the body determines the payer. With no `billing_policy` in the body, the charge comes to us. To bill the customer, add this field:

```json
{
  "billing_policy": { "bill_to": "user_profile" }
}
```

A `bill_to` of `self` has the same result as leaving the field out: we pay. Because the choice is per request, we can charge part of a customer's usage to them and cover the remainder.

**Comment 2: the beta header is needed once the field is added.** Any request carrying `billing_policy` must send the beta header `user-profiles-billing-2026-10-01`. Requests without that field do not require it.

**Comment 3: confirm that we are allowed to pay.** Anthropic can limit a developer's organization to billing customers. Under that limit we could not pay for requests ourselves, so a code path that relies on `self` or on an absent `billing_policy` would not be usable.